After skimming a headline saying a court had ruled that AI chats aren't privileged, a criminal defense attorney considered cancelling her firm's plan to adopt Claude.

The case was *United States v. Heppner* (S.D.N.Y. Feb. 2026), and Anthropic's June 2026 guidance on Claude for legal work describes its holding as narrower than the headline. The court held that a criminal defendant's own use of a consumer AI account, without his lawyers' involvement, wasn't privileged work product. Its reasoning turned on the consumer privacy terms and the absence of attorney direction. The decision said nothing about lawyers using enterprise tools, and its citations to *United States v. Adlman* and *United States v. Kovel* left open that enterprise-level AI used at an attorney's direction may be privileged. Her firm's attorney-directed use differs from the facts in *Heppner*, though Anthropic's reading is not legal advice and *Heppner* is not an appellate decision.